**Q: My understanding is that the open questions in Brand Voice guidelines are ranked, and only the top rank is labeled as blocking. Correct?**

Yes. The guideline template in Tribe AI's Brand Voice plugin for Claude Cowork sorts "Open Questions for Team Discussion" into three tiers, each with its own label. High Priority questions block guideline completion. Medium Priority questions improve quality, and Low Priority questions are nice to have. Only the High Priority tier is described as blocking. The headings appear in the template as follows:

```markdown
### High Priority (blocks guideline completion)
### Medium Priority (improves quality)
### Low Priority (nice to have)
```

Questions in all three tiers use the same entry format.